To count failed calls, an engineer on a bus-route helper proposes leaving verbose output on permanently and matching its lines with regular expressions. The service uses the Anthropic TypeScript SDK, where the verbose setting is the `'debug'` log level:

```typescript
const client = new Anthropic({ logLevel: "debug" });
```

At this level the SDK logs HTTP requests and responses, with headers and most bodies. That helps while tracing a problem, but the plan has two flaws.

First, the content. The SDK redacts some authentication-related headers, such as `authorization` and `x-api-key`, yet sensitive data in request and response bodies might still be visible in the logs.

Second, the stability. All of the SDK's log messages are intended for debugging only, and their format and content may change between releases, so an upgrade could break the regular expressions. Catching `APIError` and reading its `status` property counts failures without relying on log text.